`ca_cert_pem` is a read-only String attribute found in two nested blocks of the `anthropic_federation_issuer` data source in the Anthropic Terraform provider: `jwks.discovery` and `jwks.explicit_url`. It holds an optional custom certificate authority (CA), in PEM format, used for TLS verification of the fetch that retrieves the issuer's JSON Web Key Set (JWKS).

```hcl
output "discovery_ca" {
  value = data.anthropic_federation_issuer.example.jwks.discovery.ca_cert_pem
}
```